**Isn't context editing just a trick for shrinking the bill?**

Lower cost is one benefit, and staying within limits is another, but the feature does more. Context editing, a beta feature of the Claude API (header `context-management-2025-06-27`), selectively removes specific content from a conversation history as that history grows. The point is to curate what Claude receives. Context is a finite resource, each addition brings diminishing returns, and irrelevant material degrades the model's focus. A stale file listing from early in an agent run, for example, takes up room without helping the current step. With context editing you get fine-grained control over that curation at runtime, through tool result clearing and thinking block clearing.